**What the TTL does in SEP-2549**

The TTL (time-to-live) in the Model Context Protocol (MCP) proposal SEP-2549, created 2026-04-09 and now Final, tells a client how long a response may be considered fresh before it re-fetches. With that duration, a client can cache a server's feature lists, such as the result of `tools/list`, and depend less on notifications pushed by the server. The proposal describes the change as fully backward compatible. Because SEP-2549 is a historical record, the current MCP specification governs present behavior.